**`tools[]`: two costs of a mid-conversation edit**

`tools[]`, the array of tool definitions in a Claude Messages API request, forms the front of the prompt prefix. Editing one of its entries after a conversation has begun costs two things. The prompt cache restarts. Thinking blocks from earlier turns also become invalid, so a request that sends them back can fail with a 400; on Claude Opus 5.6, Claude Sonnet 5.6, Claude Fable 5.2 and Claude Mythos 5.2 it does so on every account.